FDA-Clinical-Protocol-Template.md is an asset of the clinical-trial-protocol skill in Anthropic's anthropics/healthcare GitHub repository. It is a template for Phase 2 and 3 trial protocols run under an FDA Investigational New Drug (IND) or Investigational Device Exemption (IDE) application. Its section 8.3.3.3, Expectedness, defines expected adverse reactions as adverse events (AEs) known to occur for the study intervention being studied. It says these should be collected in a standard, systematic format, using a grading scale based on functional assessment or magnitude of reaction.